**One place says Claude Opus 4.7 writes up to 128K tokens, another says 300K. Which number do I believe?**

Both are true, for different APIs. On the synchronous Messages API, Claude Opus 4.7 can produce at most 128K output tokens. The 300K figure applies to the Message Batches API, and it comes with two conditions: the feature is in beta, and you have to send this beta header:

```
output-300k-2026-03-24
```

So the choice depends on how long the response must be. A 90K-token report fits in an ordinary synchronous call. A 200K-token one exceeds the synchronous cap, and the route for it is the Message Batches API with that header. Anything above 300K tokens is beyond both limits for a single response.